**Why does Claude ask before opening some pages but not others?**

*Claude Desktop on 3P, Claude tab, with `{ "host": "*", "tools": ["WebFetch"] }` in `allowedEgressHosts`.*

With that entry for public web pages (20.3155.0 or later), Web Fetch opens a page without asking if the user gave its address, Web Search found it, or a page Claude already read on the same site links to it. A page whose host another list entry names opens without a question in every mode.

For other pages, the session's permission mode decides:

- **Auto mode**: the safety classifier decides, usually with no question.
- **Skip all approvals**: Claude opens it without asking.
- **Any other mode**: Claude asks first, and an unattended scheduled run goes on without the page.